**Where the user ID and Workspace ID appear on a listed user key**

A Workspace ID beginning with `wrkspc_` appears on the example key returned by the Claude API's `GET /v1/organizations/api_keys` inside an object of the form `{"type": "workspace", "workspace_id": "wrkspc_..."}`, stored under `scope`. A user ID beginning with `user_` appears in `{"type": "user_actor", "user_id": "user_..."}`, stored under `principal`. These shapes belong to the List API Keys example entry whose `key_type` is `"user"`.